**Giving Claude Code a new place to install plugins from**

When you want Claude Code to install plugins from a catalog kept in a git repository, at a URL, or in a local directory, you register that catalog first. Claude Code calls such a catalog a marketplace. Registration works from either place: type `/plugin marketplace add <source>` at the Claude Code prompt, or run `claude plugin marketplace add <source>` in your shell. A marketplace that was added correctly appears afterward in the output of this session command:

```text
/plugin marketplace list
```